**How often should I run `/clean_gone`?**

Weekly is the interval that the README of Anthropic's Commit Commands Plugin recommends for maintaining a clean branch list. The `/clean_gone` slash command finds local branches marked as [gone], meaning they have been deleted from the remote, removes any worktrees associated with them, and deletes the branches.

```bash
/clean_gone
```

Besides the weekly habit, the README calls the command especially useful after merging multiple pull requests. It describes the command as safe to run because it only removes branches already deleted remotely, and the command reports when no cleanup was needed.